Specific questions only cover the risks an analyst has already thought of. To reach the others, leave part of the request open-ended, with a line such as "Tell me what I should be worried about that I haven't asked about" or a request to flag whatever would alter the investment thesis. Such prompts often bring unexpected findings out of the filings with Claude Opus 5.5, a model that carries more of the analysis forward before it stops to ask for direction. Findings that affect the valuation still need checking against the documents.